When should the microphone and camera come on? A solo developer making an iPhone app for remote guitar lessons is unsure whether to start them before or after the student enters the call.

In the iOS join example for the Zoom Video SDK that comes with the Zoom plugin for Claude (repository anthropics/knowledge-work-plugins), media starts after the `joinSession` call. Audio goes first and video second:

```swift
try videoSDK.joinSession(
  sessionName: sessionName,
  userName: userName,
  token: token
)

try videoSDK.audioHelper.startAudio()
try videoSDK.videoHelper.startVideo()
```

The sample places those two lines directly below the join call, but its notes refine the timing: "Trigger media start after successful join callback when possible." Following that advice, the developer would call `startAudio()` and `startVideo()` once the callback has reported that the join succeeded, where his app can do so.